# Lecture notes: regions set in code and regions set in the environment

A call to Claude's US regional (CRIS) endpoint on Amazon Bedrock's `bedrock-runtime` service needs a `us.` model ID and an AWS region that `us.` covers, such as `us-west-2`. Anthropic's tools accept that region in two styles.

**Style one: a constructor argument.** The Python SDK imports `AnthropicBedrock` from `anthropic`, and the TypeScript SDK imports it from `@anthropic-ai/bedrock-sdk`. The option name follows each language's casing.

```python
client = AnthropicBedrock(aws_region="us-west-2")
```

```typescript
const client = new AnthropicBedrock({ awsRegion: "us-west-2" });
```

Both then call `client.messages.create` with `model` set to `us.anthropic.claude-opus-4-6-v1`, which is Claude Opus 4.6.

**Style two: an environment variable.** The C# SDK's `AnthropicBedrockClient`, in `Anthropic.Bedrock`, gets its region from `AWS_REGION`. US routing is then chosen by `Model = "us.anthropic.claude-opus-4-6-v1"` in `MessageCreateParams`.

```csharp
AnthropicBedrockClient client = new(
    await AnthropicBedrockCredentialsHelper.FromEnv()
    ?? throw new InvalidOperationException("AWS credentials not configured.")
);
```

The `ant` CLI uses a differently named variable:

```bash
ANTHROPIC_BEDROCK_REGION=us-west-2 ant messages create \
  --model us.anthropic.claude-opus-5-6 \
  --max-tokens 1024 \
  --message '{role: user, content: "Hello, world"}'
```

**Either style: Ruby.** After `require "anthropic"`, a bare `Anthropic::BedrockClient.new` resolves the region from `AWS_REGION`, and an argument fixes it in code.

```ruby
client = Anthropic::BedrockClient.new(aws_region: "us-west-2")
message = client.messages.create(
  model: "us.anthropic.claude-opus-4-6-v1",
  max_tokens: 256,
  messages: [{role: "user", content: "Hello, world"}]
)
```

**Version warning.** Models numbered 4.6 or lower don't support API version `2026-10-21` on Bedrock, which the latest SDK sends by default, and can answer with a 400 error. For these models, install with `pip install -U "anthropic[bedrock]<2"` or `npm install @anthropic-ai/bedrock-sdk@0`, and pin the version.